# Typography rules in the Claude Cookbook's typography-only prompt

A typography-only prompt is a block of system prompt text that directs Claude's attention to fonts alone when it generates a frontend. The version in the Claude Cookbook guide "Prompting for frontend aesthetics" (October 21, 2025), whose Python notebook calls `claude-sonnet-5-5`, rests on the premise that typography instantly signals quality. Five rules follow from that premise.

**Exclusions.** Generic fonts are ruled out by name: Inter, Roboto, Open Sans, Lato and default system fonts are marked "never use."

**Suggestions by style.** In their place, the prompt offers fonts grouped by the impression that they make.

| Style | Fonts |
|---|---|
| Code aesthetic | JetBrains Mono, Fira Code, Space Grotesk |
| Editorial | Playfair Display, Crimson Pro, Fraunces |
| Startup | Clash Display, Satoshi, Cabinet Grotesk |
| Technical | IBM Plex family, Source Sans 3 |
| Distinctive | Bricolage Grotesque, Obviously, Newsreader |

**Pairing.** High contrast is what makes a combination interesting. The prompt names three ways to get it: a display font with a monospace font, a serif with a geometric sans, or a variable font used across its weights.

**Extremes.** Differences in weight and size are meant to be large. Weights of 100 or 200 are set against 800 or 900, where a pairing of 400 and 600 is rejected. Sizes jump by a factor of 3 or more instead of 1.5.

**Commitment.** The closing instruction reads: "Pick one distinctive font, use it decisively. Load from Google Fonts. State your choice before coding." A response that follows it names the font first, then gives code that loads the font from Google Fonts.